**We run Claude through a cloud provider. I was told context editing only works on Anthropic's own API. True?**

That's mistaken. Context editing, which clears selected tool results or thinking blocks from conversation history, is available in beta through the Messages API on all of these platforms:

- Claude API
- Amazon Bedrock
- Amazon Bedrock (bedrock-runtime)
- Claude Platform on AWS
- Claude Models on Google Cloud (Anthropic managed)
- Claude Models on Google Cloud (Google managed)
- Microsoft Foundry

The status is beta on each one, including Anthropic's first-party Claude API. The required beta header is `context-management-2025-06-27`.